**I figured adding an LLM like Claude would slow down how fast tickets get an owner. What's a good speed, and is it realistic?**

The metric here is time-to-assignment, which tracks how quickly a support ticket is assigned once it has been submitted. Best-in-class systems often average under 5 minutes. Many go further and aim for near-instantaneous routing, and that is possible with LLM implementations, so using Claude does not rule out fast assignment. Speed at this step matters because faster assignment generally brings quicker resolutions and improved customer satisfaction. The criterion applies to any routing system, with an LLM or without one.